An integrations developer runs a small service that receives notifications from the company's code scanner. Since this morning it has rejected every message with a signature mismatch, although she deployed nothing.

She can check whether the signing secret changed by querying the Compliance API. In the feed at `GET /v1/compliance/activities`, `claude_code_security_webhook_secret_updated` is recorded when the HMAC signing secret for a Claude Code Security webhook is rotated.

```http
GET /v1/compliance/activities?activity_types[]=claude_code_security_webhook_secret_updated
```

The outbound webhooks themselves have three further types. `claude_code_security_webhook_created` marks a new webhook, `claude_code_security_webhook_updated` marks a change to one, and `claude_code_security_webhook_deleted` marks its removal. If notifications had stopped arriving altogether, she would add the updated and deleted types to the `activity_types[]` filter to see whether someone edited or removed the webhook.